Oliver, a product manager, prefers chatting with `@Claude` one on one. He asks his admin to flip whatever switch would let Claude reach the company's Google Cloud data from his direct messages.

No such switch exists. The Google Cloud identity is a federated connection in Claude Tag's **Federated agent access**, and federated connections function only in agent sessions. A Slack channel is an example: there Claude acts under the organization's agent identity, which the token names.

A direct message with `@Claude` is a personal session. It runs under Oliver's own account, so there is no agent identity for a token to name, and no setting turns federated connections on for it. To get his data, Oliver should ask Claude from a channel where the connection applies.